Choosing among Voyage AI's latest-generation general-purpose text embedding models means weighing retrieval quality against speed and price. When latency and cost matter most, the model tuned for them is `voyage-4-lite`. A middle ground between quality and efficiency, for general-purpose and multilingual retrieval, is `voyage-4`. For the top retrieval quality on both general-purpose and multilingual content, pick `voyage-4-large`.